**Q: I moved tokens out of a wallet a few minutes ago and now the TRES validation report flags that wallet against DeBank. I assume that's just TRES not having caught up yet?**

A: That can well be the cause. The `tres-asset-balance-validation` skill in the TRES Finance plugin for Claude Code lists sync lag among its caveats: TRES Finance balances reflect the last sync time, so recent on-chain activity may show up as a discrepancy against DeBank. A transfer made after the last TRES sync can therefore produce a delta in the report without any other problem behind it. The report itself mentions sync lag in its Notes & Caveats section, and the skill lets you rebuild the report with fresh data at any time.